**Q: I've written plenty of data docs for people. What should reference docs for an analytics agent contain, going by Anthropic's practice?**

Anthropic's data team writes its reference docs for retrieval by an LLM, as it explained in its June 2026 article on self-service analytics with Claude. The docs cover three things. They describe tables, including grain (what one row represents), scope and exclusions. They spell out the mechanics of gotchas, for example "exclude known free-email domains, but keep custom ones like anthropic.com". They also state explicit routing triggers, such as "IF the question is about experiment lift… DO NOT use for raw event counts". The team leaves out prescriptive recipes that go stale.